**Claude Opus 5 narration during agentic work**

Claude Opus 5 narrates readily in agentic sessions. It tends to announce what it is about to do, and its per-message output is often longer than prior models'. To tune narration down, describe the cadence and shape of the updates you want:

```text
Before your first tool call, say in one sentence what you're about to do. While working, give a brief update only when you find something important or change direction. When you finish, lead with the outcome: your first sentence should answer "what happened" or "what did you find," with supporting detail after it for readers who want it.
```